**Q: Dev setup for Claude Code Action. Steps?**

Begin by forking the anthropics/claude-code-action repository on GitHub, then clone your fork and move into its directory:

```bash
git clone https://github.com/your-username/claude-code-action.git
cd claude-code-action
```

Next, install the dependencies with the Bun runtime:

```bash
bun install
```

The last step is to set your Anthropic API key, which the project lists as a prerequisite for testing:

```bash
export ANTHROPIC_API_KEY="your-api-key-here"
```

Replace `your-username` with your GitHub username and `your-api-key-here` with your own key. These three steps, fork and clone, install dependencies, and set the key, are the full setup given in the repository's contributing guide.